# Troubleshooting: unexpected results from the `workspace_ids[]` filter

The Claude API endpoint `GET /v1/organizations/telemetry_destinations` accepts an optional `workspace_ids[]` query parameter. Given workspace IDs of the form `wrkspc_...`, up to 100 per request, it returns only the telemetry destinations that cover at least one of those workspaces. Most surprises come from how "cover" is defined.

**Symptom: a destination appears even though it never names my workspace.**
A destination covers a workspace in any of three cases: its `workspaces.type` is `all`, its `include` list contains the workspace, or its `exclude` list does not contain the workspace. In the first and third cases the workspace ID is not written anywhere on the destination, yet the destination matches.

**Symptom: the results include a destination that is not enabled.**
The filter looks at workspace coverage only. Destinations in either state can match, so a filtered list is not a list of enabled destinations. Check each returned object's `state.type` for `enabled` when that distinction matters.

**Symptom: nothing comes back, although an `all` destination exists.**
Verify the ID. A value that is not the ID of one of the organization's own workspaces matches no destination at all, including destinations whose type is `all`. A mistyped ID or one copied from a different organization produces this result.

**Symptom: sending two IDs returns destinations that cover only one of them.**
This is the intended behavior. A destination qualifies by covering at least one of the listed workspaces, and it does not need to cover them all.